On a machine outside Google Cloud, Claude Code's self-hosted Agent Proxy can take its Google Cloud identity from a credential file. You point the proxy at that file by putting its path in the `GOOGLE_APPLICATION_CREDENTIALS` environment variable. Startup won't catch a mistake here: a bad credential file doesn't stop the proxy from launching. The way to verify the setup is a test request after the proxy is running.